**Q: Which connector in Claude for Financial Services gets me KPIs out of SEC filings?**

Daloopa. In Claude for Financial Services, the Daloopa connector supplies high-quality fundamentals and KPIs drawn from SEC filings. It is one of the Model Context Protocol (MCP) connectors that link Claude directly to financial data providers, so you can request that data in natural language and get an answer with source citations. Access has two conditions: you need Claude for Financial Services, and you need a valid license for the data provider, in this case Daloopa.